The Zoom Meeting SDK, as described by the Zoom plugin for Claude in anthropics/knowledge-work-plugins, has a core constraint on concurrent meetings. In most SDK/client integrations, a single Meeting SDK client instance is designed around one active meeting session at a time. The plugin's meeting-sdk reference "Multiple Meetings and Multiple Instances" states this for most integrations, not for all of them.